**Two problems solved by scoping tools**

Two things could go wrong when agents assemble a sales proposal. The agent that models prices might fetch a competitor's figure from the web, and the agent that coordinates the team might have its context filled with an entire library of case studies. The Claude Cookbook's Northstar example, built on the Claude Managed Agents beta and its multi-agent coordinator pattern, credits one design choice with preventing both. That choice is scoping tools per role: each specialist subagent, such as the pricing modeler or the case-study picker, is handed just the tools for its own task.